**Publishing a Claude Code artifact from a network location**

A file at a `\\host\share` path or under a `/net` automount was turned away when published as an artifact, starting with Claude Code 2.1.284 on September 28, 2026, because both count as network shares. A file on a share could get past the refusal only when it sat on a mapped network drive, and that drive also had to be added using `--add-dir`.